**Q: I've talked with Claude about my clinic plenty of times before. I assume the legal-clinic setup will pull from those chats and from the CLAUDE.md in my home directory?**

It won't. The cold-start-interview skill, which sets up the legal-clinic plugin in Anthropic's claude-for-legal repository, builds a fresh clinic profile from two inputs: your answers, and the documents you upload during the interview (handbook, filing guides, local rules, intake forms, example case files). It does not read personal Claude history, other conversations or the home-directory CLAUDE.md. Even a detail from earlier in the same conversation, such as your school or practice area, is something the skill tells Claude to ask about before folding it in. Nothing is added to the configuration unless you type it or approve it.